**Q: I'm curious how these Claude Code mods come about. Who thought up Token Weather, and can I read the build conversation?**

Claude came up with it. Token Weather began as one of ten mod ideas that Claude wrote, and the pitch said it answers "why did Claude forget that?" at a glance. The build prompt picked this idea and two others by number:

> implement 1,2,7. give me zips for them. test them in claude code and get me screenshots of what they look like when used.

You can't read the transcript. It was not shared, because the build ran in an internal workspace. The mod's README in anthropics/claude-code-playground does reproduce the idea as written and the build prompt.